**Pipeline trace: which Claude Platform limit does each stage spend?**

A recipe publisher on the Start tier refreshes its catalog in four stages. This trace follows the traffic and names the limit that each stage draws on.

1. **Upload and clean up files.** The job uploads new files, lists what exists, and deletes stale ones through the Files API. All of these calls spend one per-organization limit, which covers upload, list, retrieve, download, and delete together. It is separate from the Messages API rate limits. A noisy listing loop uses capacity that uploads need.

2. **Start agent sessions.** The job creates 900 Claude Managed Agents sessions. Create endpoints (agents, sessions, and environments, for example) allow 300 requests per minute for the organization, so this stage needs at least three minutes.

3. **Check on the sessions.** Retrieve, list, and stream calls are Managed Agents read endpoints, limited to 1,200 requests per minute. Retrieving all 900 sessions once a minute fits; twice a minute, at 1,800 calls, does not. Both Managed Agents limits are independent of the Messages API limits.

4. **Tag the recipes.** The job sends 180,000 items to the Message Batches API. Start tier permits 1,000 requests per minute, 100,000 batch requests in one batch, and 200,000 in the processing queue. The items need two batches. The queue counts batch requests, the individual parts of a batch, so these two submissions occupy 180,000 places and leave 20,000. A place frees up only once the model has successfully processed its request.